**Reading connector requests from Rust, and the ID they use**

A connector request is addressed by `directory_connector_id`, unlike a connector itself, whose path uses `connector_id`. One request is read at `GET /v1/organizations/connector_requests/{directory_connector_id}` as a `BetaConnectorRequest`, and the organization's requests are listed at `GET /v1/organizations/connector_requests` as `Page<BetaConnectorRequest>`. In the Anthropic Rust SDK, these two beta reads are `retrieve(ConnectorRequestRetrieveParams)` and `list(ConnectorRequestListParams)`, both called on `client.beta().organization().connector_requests()`.

```rust
// params: ConnectorRequestListParams; returns Page<BetaConnectorRequest>
client.beta().organization().connector_requests().list(params).await
```